In Anthropic's claude-for-legal repository, the `vendor-ai-review` skill gives Claude a prompt for mapping the layers of providers behind a vendor's AI product: "Walk me through the stack — what does [SaaS tool] use under the hood? Is it built on a cloud AI service? Does it call a model provider directly or through a gateway? Does it use a hosted knowledge base?" Once the layers are known, the skill has Claude review the terms at each one, not just the top.